# Questions and answers: which machine does what in an MCP sign-in over SSH

These answers cover Claude Desktop SSH sessions on a Linux remote machine, for an MCP server whose entry in your computer's `claude_desktop_config.json` runs `mcp-remote` without an `env` block.

**The status line says `Needs a browser sign-in on <host>.` Where do I use a browser?**
On your own computer. The remote machine supplies the sign-in link through a terminal.

**What comes first?**
Stopping the server's existing processes on the remote machine. List them, then run `kill` on the leading PID of any line with your server's URL:

```bash
pgrep -u "$(id -un)" -af '^[^ ]*node [^ ]*/mcp-remote '
```

**How do I get the link?**
Start the server's configured command in that same remote terminal, for example `npx mcp-remote https://mcp.example.com/mcp`, and don't stop it yet. The link follows `Please authorize this client by visiting:`. Open it locally and approve the sign-in.

**The browser redirected to `http://localhost:` and showed a load error. Should I start over?**
No. Disregard the error and copy the whole URL.

**Where does that URL go?**
Into a second terminal on the remote machine, after you run this command:

```bash
read -r url && printf 'url = "%s"\n' "$url" | curl --noproxy localhost -K -
```

**Nothing appeared after I ran it. Is it stuck?**
The command displays no prompt. Paste the URL and press **Enter**, and the output includes `Authorization successful!`.

**What remains?**
End the first terminal's command with `Ctrl+C`. Back in Desktop, type `/mcp` in the prompt box and choose **Reconnect** in the row for that server.